**Q: We have lots of plugin marketplaces but only 20 come back. Do I ask for page=2?**

The `page` parameter takes a token, not a page number. List Plugin Marketplaces in the Claude API returns 20 items per page by default, together with a `next_page` field. Copy that field's token into the `page` query parameter of your next request:

```bash
curl "https://api.anthropic.com/v1/organizations/plugin_marketplaces?page=page_MjAyNi0wOS0xNlQxNDowNTowOVo" \
    -H 'anthropic-version: 2026-10-21' \
    -H "Authorization: Bearer $ANTHROPIC_API_KEY"
```

Substitute the token from your own response, and repeat while `next_page` holds a token, since it can also be null. For larger pages, set `limit` anywhere from `1` to `1000`. The Plugins API is available to Claude Enterprise organizations only, not to Claude Platform (Claude Console) organizations or organizations with HIPAA readiness enabled.